**Five misconceptions about hillclimb eval reports**

Hillclimb reports are rendered from `state.json` (state schema v2), where variants such as `baseline` and `v1` are scored on cases called examples, often over several repetitions, or reps. Each belief below leads to a wrong adapter or a wrong reading.

**"Results are stored under each variant."** They are stored under each `Example`. Its required `results` field maps variant ids to `RepResult[]` arrays, and an empty array is valid for a variant.

**"A good rep says `status: 'ok'`."** A successful rep has no `status` field at all. The field appears only when the rep is not `'ok'`, for example `'truncated'`, and `scores` is then the empty object `{}`.

**"Tags are an unordered set of labels."** Order carries meaning. Version 2 replaced v1's singular `category` with the `tags` array, the UI clusters rows by `tags[0]`, and the remaining entries work as secondary filters. `["billing", "long"]` and `["long", "billing"]` therefore group a row differently.

**"HTML attachments are pasted straight into the report page."** An attachment of kind `html` is displayed in a sandboxed, scrollable iframe. A `pdf` attachment appears in a scrollable embed that uses the browser's native viewer.

**"Overlapping intervals mean a tie."** A `SplitScore` is a variant's unpaired score on a split, with optional `ci_lo` and `ci_hi`. Two of these intervals can overlap while the `PairedDelta`, which compares the variants case by case, is clearly non-zero. The paired test is more powerful because between-case variance cancels.